**Choosing the base branch on GitLab, Bitbucket, or Azure DevOps**

When your pull request (a merge request, on GitLab) should have a particular base branch, you can tell Claude Code which one. First make sure that you aren't on the default branch, since the command has to be typed from a different one. Then add the remote and the branch name as an argument, which both `/ship` and `/steward` accept on these hosts, for instance `/steward origin/develop`.